Tool matching under preserved thinking uses the tool name as the key. On Claude API models with this check, such as Claude Fable 5.1 and Claude Haiku 5.5, the `tools` array is treated as a set when replayed `thinking` blocks are validated, so its order is irrelevant and a tool field left at its default makes no difference. The definitions themselves still have to match. The Python diff script `prefix_diff.py` reports a changed description as a mismatch:

```text
tools: lookup_order description changed at char 23: "...order by id." -> "...order by id. Today is 2026-09-02."
```